`request-id` is a response header of the Claude API that carries a globally unique identifier for the request. It looks like this:

```
request-id: req_018EeWyXxfu5pfWkrYcMdjWG
```

Include this value when contacting support about a specific request. Claude Platform on AWS, the Anthropic-operated platform on AWS, sends the standard `request-id` header and adds an AWS request ID in the `x-amzn-requestid` header.